In the trades especially, the strongest applicant often hands in the worst-looking resume, according to Anthropic's hiring-screener skill in the small-business plugin. The skill holds that a school's name, a polished document and an inflated job title reflect money and schooling much more than competence at the job. Its bad example ranks a tidy two-page resume from a well-known company above a one-page list from a small shop without comparing what each person actually did. The skill calls this mistake the "prestige proxy."